Which agent field in Claude Managed Agents handles setups that go beyond a single agent? Subagents, dynamic workflows and the advisor do not get separate top-level fields on the agent object, the persisted configuration that sessions reference by ID. All three are configured through one optional object, which an agent that needs none of them simply leaves out. That object is `multiagent`.